`frontmatter-reference.md` is a reference file in the command-development skill of the plugin-dev plugin, published in the GitHub repository anthropics/claude-plugins-official. It specifies the YAML frontmatter fields that Claude Code slash commands can use. The file opens with the title "Command Frontmatter Reference" and goes through fields such as `description`, `allowed-tools`, `model` and `argument-hint`, giving each one's type, default, purpose, examples and best practices. Its path in the repository is:

```
plugins/plugin-dev/skills/command-development/references/frontmatter-reference.md
```